**Why an SSH Code session could be refused for its credential kind**

A session-start refusal that named a credential kind meant the third-party (3P) deployment was using file-based credentials, which SSH remote sessions in the Code tab did not accept. Bedrock and Vertex setups needed token-based credentials instead, while gateway, Claude API key and Foundry setups were supported. These conditions applied to sessions enabled through the beta `sshHostAllowlist` key, which Claude Desktop v1.40609.0 introduced on 2026-08-27.